A technical writer at a small software firm is compiling a timeline of Anthropic's developer events for her team's internal wiki. She has a note that Boris Cherny appeared in a short morning slot in San Francisco in the spring of 2026, but she lacks the title, the day and the hour.

The slot she is looking for is the "Community general session" at Code w/ Claude 2026 San Francisco, Anthropic's developer conference. It was scheduled for May 7, 2026, in San Francisco, USA, starting at 09:30AM and ending at 09:45AM, which makes it a fifteen-minute session. Boris Cherny of Anthropic was listed as the speaker.

Her wiki entry can therefore read: Community general session, Code w/ Claude 2026 San Francisco, May 7, 2026, 09:30AM – 09:45AM, speaker Boris Cherny (Anthropic).